**Our last three prompt variants all beat the frozen baseline in nearly 100% of cases. I can't rank them anymore. Is the eval used up?**

The metric has saturated, but the eval is still usable. In a pairwise eval of a Claude app, a judge compares each variant's output with saved reference outputs. Once a variant sits near 100% against that reference, the win rate stops discriminating.

Freeze that variant's outputs to disk as a second reference, and judge later variants against both sets. Your report then carries two win-rate columns forward: one against the original baseline and one against the new reference. Add the second reference alongside the first; the original should not be replaced.